**Q: I thought MCP was only about tools. Does the Claude Academy API course teach anything else about it?**

It teaches resources and prompts too. MCP is the Model Context Protocol, and the Claude Academy course "Building with the Claude API" has a section called "Model Context Protocol". Following an introduction, it has lessons on MCP clients, project setup, defining tools with MCP, the server inspector and implementing a client. Resources then get two lessons, "Defining resources" and "Accessing resources". Prompts also get two, "Defining prompts" and "Prompts in the client". The section's last item is a quiz on Model Context Protocol.